**Q: I total write calls for May 2026 by looping over days and skipping the nulls. Is that the correct method?**

Summing per-day values is right, but skipping nulls gives the wrong result for May. In the Claude API's beta Get Connector Usage endpoint (`GET /v1/organizations/analytics/connectors`, Claude Enterprise, `read:analytics` scope), `read_call_count`, `write_call_count` and `unclassified_call_count` are null, never 0, when the read/write split is not enabled for the organization or the day predates 2026-05-29. A window that extends before 2026-05-29 should be treated as null as a whole, not summed over only its covered days. Rollup mode, requested with `starting_date` and `ending_date`, applies both rules server-side: it sums the days and returns null for a window that reaches back too far.